A case's transcript and its score, in `/claude-api hillclimb`, must originate in one and the same model call. The flow, which improves a Claude-powered app against a fixed eval, rules out re-running the model separately to collect a transcript while the grader scores another response. Doing so yields a grade for one sample and a transcript of a different sample, so the pair no longer describes a single attempt at the case.